**When Claude asks before opening a public page**

In the Claude tab of Claude Desktop on third-party (3P), Claude asks before fetching an unfamiliar page in every permission mode except two. In Skip all approvals it opens the page, and in Auto mode the safety classifier decides, usually without a question. A scheduled run with nobody attending continues without that page. No question comes when the user supplied the address, Web Search returned it, an already-read page on that site links to it, or another allowlist entry names the host. These rules come with the public web pages entry in `allowedEgressHosts`, `{ "host": "*", "tools": ["WebFetch"] }`, from version 20.3155.0.